Reconstructing how a session was configured is not possible from its Compliance API transcript alone. For a session on a user's machine, the system prompt is replaced with a marker message, and citation metadata on `text` blocks is dropped; both of these omissions are stated for local session transcripts. A broader gap covers local and remote (cloud) sessions alike: Anthropic's Compliance API leaves tool definitions and MCP server configuration out of their transcripts.